"Which feature do you need a number for first?" is a useful opening question when an app built on Claude does several jobs. The test inputs and grading that suit its classifier differ from those its summarizer needs, and an agent loop differs again. Folding all of them into one grand benchmark ignores those differences. The answer to the question picks out one use-case or feature, called a flow, and the resulting scope is one flow per eval.